**Workload authorization grants on a self-hosted Claude Managed Agents server**

A workload authorization grant lets a self-hosted Claude Managed Agents server obtain an agent's access token from an OAuth authorization server. The matching vault credential has the type `wag`. Grants depend on three pieces of configuration: the agent identity settings, entries in `mcp.allowed_hostnames`, and the list `agent_identity.wag.authorization_servers`.

That list names the authorization servers to ask for tokens. It is a file-only setting, so it goes in the server's YAML settings file and has no environment variable. When the list is absent, the server accepts no new `wag` credential, and calls made under one that is already stored fail.

Two fields are required in every entry. `issuer` is the issuer URL exactly as the authorization server's metadata gives it. `urls` holds the URL prefixes of the MCP servers that this authorization server protects. Prefixes are compared by whole path segments on the same scheme, host and port, and a prefix without a path covers all paths.

```yaml
agent_identity:
  wag:
    authorization_servers:
      - issuer: https://auth.example.com
        urls:
          - https://mcp.example.com/tools
        client_id: managed-agents
```

The other two fields are optional and have no default. `client_id` is the OAuth client ID, for an authorization server that needs a registered client. No client secret accompanies it, because the agent identity signing key authenticates the client.

`allowed_step_up_scopes` lists values beyond the credential's scope that an MCP server can request by returning an `insufficient_scope` error. Its effect is broad: if the authorization server allows it, any MCP server under the entry can add the listed values to any agent's token, and no person approves the addition.